**Q: Can I get Claude to batch its work into fewer tool calls? My Claude Sonnet 5 agent makes a separate call for every little operation.**

Try a lower effort level. Effort is the Messages API setting (`output_config.effort`) that controls how many tokens Claude spends, and it covers tool calls and their arguments along with the text written around them. At lower levels, Claude Sonnet 5 and the other models that support effort tend to make fewer tool calls and to combine several operations into one call. At higher levels they might call tools more often. Claude Sonnet 5 defaults to `high`, so `medium` is the next step down. These are tendencies rather than guarantees, and lower levels give up some capability in exchange for faster, cheaper responses.